**Onboarding briefing: what to know before running session threads in Claude Managed Agents**

A multiagent session in Claude Managed Agents places each agent in a session thread of its own. The session-level event stream serves as the primary thread, and subagents work on child threads. This briefing covers access, stored data, and whose words count when tool calls are evaluated.

Access depends on one header, `managed-agents-2026-04-01`. Session threads are always on in Managed Agents, and they carry beta status regardless of the model. Teams can reach them through the Claude API, Amazon Bedrock, Claude Platform on AWS, or Claude Models on Google Cloud (Anthropic managed).

Transcripts remain after the work ends. Because sessions are stateful resources, a transcript persists until you delete it. The feature isn't eligible for zero data retention (ZDR), with self-hosted Managed Agents under Legacy ZDR as the only exception. HIPAA eligibility is absent as well, for Managed Agents and for all of its sub-features, session threads included. These data handling terms cover `/v1/agents`, `/v1/sessions`, and `/v1/environments`.

Intent comes from your client and not from the delegating agent. Under the `auto` permission policy, your `user.message` events can lead the server to allow a tool call that would otherwise be denied. A subagent's thread contains nothing that qualifies as your intent, because your client doesn't post messages there and the messages from the primary thread's agent are not counted. For example, when the primary thread's agent tells a `code-reviewer` subagent to run a certain tool, the server doesn't treat that instruction as your intent.